A developer with no screen reader may want to silence a Claude Code startup notice about screen reader mode. One fix is to delete both the `axScreenReader` key and the `CLAUDE_AX_SCREEN_READER` variable from the project's settings files. Another is to put this in the user settings file:

```json
{
  "axScreenReader": false
}
```

Leaving things as they are is also fine. The notice in question reads `Screen reader mode is off: project settings can't turn it on`.